A salesperson who wants each call recorded in Salesforce, without matching calendar invites to contacts by hand, can write a short note per call and leave the rest to a browser extension. The extension pulls meetings from Google Calendar, finds the attendees among Salesforce contacts, and turns the notes into draft activity logs that wait for review before any record is created. This workflow runs in Claude in Chrome, which all paid plan users can install.